Because the detailed account of an incident belongs in the postmortem document, an agent's triage reply in Anthropic's "Ship Your First Managed Agent" workshop stays short. Whatever the agent writes before its final "Root cause:" line counts as evidence and is meant to be brief. This division between a compact reply and a longer postmortem is set by the `incident-triage-runbook` skill, the SRE team's runbook for latency and error-rate incidents in the anthropics/cwc-workshops repository.